**`Shift+Tab` in the Claude Code CLI**

`Shift+Tab` cycles through permission modes while a Claude Code CLI session is running. If the session is in `auto`, the first press moves it to `default`, which is Manual mode. The order then goes `default` → `acceptEdits` → `plan`, with `plan` included only where it's available. Sessions in which `/plan` opens a sidebar skip `plan`.